**Python, memory saved to a folder next to my script, no manual loop. Snippet?**

Combine `BetaLocalFilesystemMemoryTool` with the tool runner from the Anthropic Python SDK:

```python
import anthropic
from anthropic.tools import BetaLocalFilesystemMemoryTool

client = anthropic.Anthropic()
memory = BetaLocalFilesystemMemoryTool(base_path="./memory")

runner = client.beta.messages.tool_runner(
    model="claude-opus-5-6",
    max_tokens=1024,
    messages=[
        {
            "role": "user",
            "content": "Remember that our team ships releases on Thursdays.",
        }
    ],
    tools=[memory],
)

final_message = runner.until_done()
print(final_message.content)
```

The class is imported from `anthropic.tools`, and `base_path` points it at your folder. You pass the object itself in `tools`. The runner handles the exchange of memory requests and results with `claude-opus-5-6`, and `until_done()` returns the final message. The runner is under `client.beta`, but Claude's memory tool needs no beta header.